Skills in the Claude apps are directories of instructions, scripts, and resources that Claude loads for specific tasks. They are available on six plans: Free, Pro, Max, Ultra, Team, and Enterprise. Being on one of these plans is not enough by itself, because skills run in Claude's code sandbox. The Code execution and file creation capability must therefore be turned on before skills work in claude.ai or the Claude desktop app.